`ant --debug beta:agents list` lists agents, a beta resource of the Claude API, and reveals the HTTP request that the `ant` command-line tool makes to do so. The debug output begins with the request line and the host:

```text
GET /v1/agents HTTP/1.1
Host: api.anthropic.com
```

These two lines show that the `list` action on `beta:agents` is a `GET` on the path `/v1/agents`, made over HTTP/1.1 to `api.anthropic.com`.